What comes with Token Efficiency Audit

Before adding anything to Claude, Priya, a freelance bookkeeper, likes to know how many pieces it brings and what they are called, so that she can recognize them later. She is considering a plugin that reviews token usage and asks what is actually inside it.

Token Efficiency Audit, listed in the Claude marketplace, includes two components. Its "What's included" list names them `token-efficiency-audit` and `token-efficiency-expert`.

The names are easy to mix up because both begin with `token-efficiency-`, and the first repeats the plugin's own name in lowercase with hyphens. The listing describes `token-efficiency-audit` as running a comprehensive token-efficiency audit on Claude usage patterns. Priya writes both names in her notes: one ends in `audit`, the other in `expert`.